**`organization_id` is deprecated**

`organization_id` is a deprecated string field in the Compliance API's Get chat messages response. It holds the ID of the organization that the chat belongs to, with a value such as `org_abc123`. The same response also carries `organization_uuid`, the UUID of that organization, which is not marked as deprecated. The two appear together:

```json
"organization_id": "org_abc123",
"organization_uuid": "abcdef01-2345-6789-abcd-ef0123456789"
```